`cache_control` may appear at two levels of one Claude Messages API request. On the system prompt block it is an explicit cache breakpoint that caches the system prompt. At the top level it enables automatic caching, which handles the conversation and uses one of the 4 breakpoint slots. The top-level field causes a 400 error on Amazon Bedrock (`bedrock-runtime`).

```json
{
  "model": "claude-opus-5-6",
  "max_tokens": 1024,
  "cache_control": { "type": "ephemeral" },
  "system": [
    {
      "type": "text",
      "text": "You are a helpful assistant.",
      "cache_control": { "type": "ephemeral" }
    }
  ],
  "messages": [{ "role": "user", "content": "What are the key terms?" }]
}
```